Zendesk, or another support ticket system like it, can act as the trigger for a routing service built on Claude. This is the push-based approach: the ticket system starts your code by sending a webhook event to the routing service, which then classifies the ticket's intent and routes it. Your code does not pull tickets on a schedule in this design, as it would under the pull-based approach. Push-based integration needs you to expose a public endpoint.